A school district analyst is putting attendance rates on a dashboard and needs them to read like "94.2%" rather than a bare decimal. He also wonders what happens if he asks for a style the code doesn't recognize. The `formatValue(value, format)` helper in the `/build-dashboard` skill, from the data plugin of Anthropic's knowledge-work-plugins repository, handles three named formats: `'currency'`, `'percent'` and `'number'`. Two of its branches answer his questions:

```javascript
case 'percent':
    return `${value.toFixed(1)}%`;
```

```javascript
default:
    return value.toString();
```

The `'percent'` format prints one decimal and a `%` sign. It does no multiplication, so he passes 94.2 to get "94.2%". Any format string other than the three supported ones reaches the `default` branch, which returns the value through `value.toString()` with no symbols or abbreviation.